Three verdicts report how a built module fared in verification: `PROVEN`, `PARTLY PROVEN` and `NOT PROVEN`. The last two come with a one-line statement of the first reason. They are taken from `analysis/<system>/VERIFICATION.json` once `/code-modernization:modernize-verify` has run, and each appears twice, as a chip in the module list and as a mark on the module's tile. For a same-stack uplift, a single verdict applies to the entire upgrade. These marks belong to the live progress pane of Claude Code's code-modernization plugin.